**Q: Registering my OIDC provider for Claude's Workload Identity Federation, I got back `issuer_url: url must use https scheme`. What else is checked, so I can fix it all at once?**

That message is a `400 invalid_request_error`, and the prefix before the colon names the field that failed. Anthropic validates three URL fields: `issuer_url`, `jwks.discovery_base` and `jwks.url` (JWKS is the JSON Web Key Set holding your provider's keys). For a URL that Anthropic connects to, the checks are:

- The scheme is `https`.
- The port is `443`, written out or left as the default.
- The host is your provider's public DNS hostname and resolves to public IP addresses.

A raw IP address as the host is refused, since IP literals aren't accepted.